An ID such as `estrg_01SDCCSbTxrXDpWc1phhtcfK` is what you carry forward after registering a Google Cloud bucket for customer-owned storage, a part of Enterprise Frontier Safeguards (beta). It arrives on an object of type `external_storage` that starts out as `pending_configuration` with a null `setup_template_version`. In Python, the Admin API call that returns it is `external_storage.create`:

```python
client = anthropic.Anthropic()

storage = client.beta.organization.external_storage.create(
    display_name="Claude retention",
    provider_config={
        "type": "gcp",
        "project_number": "123456789012",
        "bucket_name": "acme-claude-retention",
        "region": "us-east5",
    },
)

print(f"id: {storage.id}")
print(f"status: {storage.status.type}")
```